**Q: A colleague says that skipping a Claude model's higher effort levels after it passes our eval secretly assumes more effort means better quality. Is she right?**

She isn't, at least when the search goal is cost. In the model tier × effort walk, a passing cell becomes the incumbent, the cheapest known configuration that clears the quality floor. Every cell to its right in the row uses the same model at higher effort and costs more. Such a cell might score better, worse or the same, but it cannot beat the incumbent on cost in any of those cases.

The row-drop therefore rests on price alone and makes no quality assumption. That is why it still holds when quality is non-monotonic in effort.